In a very large Claude organization, hand-picking which workspaces export traces to one observability endpoint runs into a ceiling at 1,000 picks. The picks are made in the Console search box that appears when **Workspaces** is set to **Selected** or **All except**. That figure is the limit on workspaces you select for one OpenTelemetry destination, the endpoint configuration to which the Claude API delivers spans.